One nightly bulk job at a used-car marketplace mixes one-line listing titles with long model-history articles. The developer wants only the articles to be continuable if they stop early, and looks for a switch on the job as a whole.

In a Message Batch on the Claude API, Resumable Messages (beta) is turned on request by request. The developer creates the batch with the `resumption-2026-10-08` header and adds the setting to the `params` of each request that might need resuming, next to its messages:

```json
"params": {
  "model": "claude-opus-5-6",
  "max_tokens": 32768,
  "resumption": {"type": "enabled"}
}
```

The title requests can leave it out. An article that pauses can then return a resumption token for a later batch. Enabling the setting doesn't guarantee one, because a request can stop early without a token, so the marketplace's code must handle that outcome too.